By default, listing rate limits for a Claude organization or workspace isn't split into pages: all remaining entries arrive together and `next_page` is `null`. Splitting starts when you cap the response size at a number from 1 to 1,000 and the cap truncates the list. The Rate Limits API then puts a cursor in `next_page`, which the client resends as `page` with unchanged filters, repeating until it has everything. The query parameter that opts in to this behavior is `limit`.